Reading organization metadata through the Claude Compliance API (organizations, roles, groups, effective settings, or Security posture) fails with a 403 `permission_error` in two common situations. One is a Compliance Access Key created without the required scope. The other is a Console Admin API key from the Claude Console's Admin keys page, which is unable to hold that scope. The error lists `read:org_audit` as one accepted option, and the fix is a new Compliance Access Key created with the other: `read:compliance_org_data`.